**Q: I blocked a site, but an employee typed the address into Cowork's built-in browser and the page opened. Is the blocklist failing?**

The blocklist is working as designed. On Team and Enterprise plans, the allowlist and blocklist for Claude in Chrome and the Claude Cowork built-in browser govern which URLs Claude can navigate to and act on. When a user manually types a blocked URL into the built-in browser, which is part of the Claude Desktop app, the page still loads. It shows a banner reading "This site is blocked by your organization's policy," and Claude's tools are disabled on that page. The person can see the site, but Claude can't act on it.